"Where the figures go" is a rule in the asset-comps synthesis phase (`anthropics/life-sciences` repository). If a drug has a row in the Main rivals table or a category table, its paragraph doesn't repeat that row's figures. It says what they mean for the subject asset, the drug being mapped, and adds only figures the row omits, such as durability, a subgroup or another adverse event rate. A drug without such a row carries all its figures in its paragraph. One exception applies: a program sharing a group row in the Main rivals table has its figures in its Pipeline table row.